On-demand upload transcription, as described in the `scribe` skill of the partner-built Zoom plugin for Claude, uses Zoom Scribe's fast mode to turn one uploaded file into a transcript that the user expects immediately. The skill names four common downstream uses for those transcripts: post-call summaries, ticket enrichment, searchable clip libraries, and internal review or handoff notes.